No restriction by port or method is recorded as an absence of values when the Activity Feed describes a Claude Tag domain entry. Matching every port gives an empty `ports` field, and matching every method gives an empty `methods` field, in `ccr_agent_proxy_rule_created` and `ccr_agent_proxy_rule_updated`. Don't draw that conclusion for an organization that has a customer-managed encryption key or couldn't be checked for one: its events leave fields such as `hosts` and `methods` empty regardless of the change. Claude Enterprise organizations alone can use the beta Claude Tag API.